**I hop between five repos a day. Do I really need to add my plugin marketplace to Claude Code again in every one of them?**

You don't. Claude Code keeps its record of fetched marketplaces in `known_marketplaces.json` under `~/.claude/plugins/`, and each user has exactly one such file. Because the record belongs to you and not to a project, a marketplace added while working in one project is available in all the others. If you open the file, you'll find four values stored for every marketplace Claude Code has fetched: `source`, `installLocation`, `lastUpdated`, and `autoUpdate`. Individual plugin installs are tracked elsewhere, in `installed_plugins.json` in the same directory.